Mei maintains a script that fetches flagged messages for a tutoring platform. Some of the platform's Claude API messages were recorded against a user profile, whose ID looks like `uprof_...`, and others were recorded with none. She needs to know whether one request shape covers both groups.

It doesn't. Get Review Item (`GET /v1/compliance/review/items/{item_id}`, a beta Compliance API endpoint) has an optional `anthropic-user-profile-id` header. Send the profile's ID in it for a message recorded with a user profile, and leave the header out for a message recorded with none.

```bash
curl https://api.anthropic.com/v1/compliance/review/items/$ITEM_ID \
    -H 'anthropic-version: 2026-10-21' \
    -H "anthropic-user-profile-id: $PROFILE_ID" \
    -H "Authorization: Bearer $ANTHROPIC_API_KEY"
```

Mei's script adds that line conditionally. The endpoint accepts two other optional headers, `anthropic-version` and `anthropic-beta`.